**Q: How do I build a credential that acts as another service account and use it for Claude calls on Vertex AI in JavaScript?**

Acting as another service account is called impersonation. Import `GoogleAuth` and `Impersonated` from `google-auth-library`, build the credential, and pass it as the `authClient` option of `AnthropicVertex` from `@anthropic-ai/vertex-sdk`:

```js
import { AnthropicVertex } from '@anthropic-ai/vertex-sdk';
import { GoogleAuth, Impersonated } from 'google-auth-library';

const authClient = new Impersonated({
  sourceClient: await new GoogleAuth().getClient(),
  targetPrincipal: 'impersonated-account@projectID.iam.gserviceaccount.com',
  lifetime: 30,
  delegates: [],
  targetScopes: ['https://www.googleapis.com/auth/cloud-platform'],
});

const client = new AnthropicVertex({
  authClient,
  region: 'global',
  projectId: 'my-project-id',
});
```

Put the account you want to impersonate in `targetPrincipal`. Note the `await` on `getClient()` for `sourceClient`, and that `targetScopes` is an array. This example also sets `lifetime` to 30 and leaves `delegates` empty.